**Where a Claude Tag setting comes from: the `sources` block**

The Anthropic Terraform provider, which is public beta software, includes a data source named `anthropic_beta_claude_tag_slack_workspace`. It describes a Slack workspace that an organization has connected, either itself or through its Slack Enterprise Grid. Two read-only blocks work as a pair: `settings` holds values, and `sources` names the settings level that each value comes from.

`sources` has one member per setting, six in all: `enabled`, `environment_id`, `guest_policy`, `instructions`, `model` and `reply_mode`. Five of these are single Attributes. The exception is `instructions`, which is an Attributes List. Instructions for Claude add up, with the text of every level that sets them joined together, so one level cannot describe their origin. The list names every contributing level, broadest first, in the order the text is joined. When no level contributes text, the list is empty.

The settings `enabled` (whether Claude is on) and `environment_id` (the environment Claude's sessions run in, or a self-hosted runner pool) follow another rule: the nearest level that sets the value decides. Under `sources.enabled` and `sources.environment_id`, the possible levels appear as six read-only members:

- `default`
- `slack_channel`
- `slack_default`
- `slack_grid_channel`
- `slack_parent_channel`
- `slack_workspace`

`reply_mode`, which describes how Claude takes part in a channel, has its own rule. Only a channel stores one, and no level passes one on. Accordingly, `sources.reply_mode` names the channel when the channel stores a mode. When the data source is read with `include_inherited=true` and no mode is stored, it is `default`.